**Protocol Era and Log Level per Request (MCP Inspector Server Settings)**

**Protocol Era** is a per-server option in the Server Settings of the MCP Inspector web client, and it takes one of three values: `legacy`, `auto` or `modern`. **Log Level per Request**, in the same dialog, concerns modern-era connections. It sets the log level that such a connection stamps on each outgoing request by default. Setting it to `off` opts out.